# Briefing: Thread error details in the Claude Messages API

The Claude Messages API defines five error-detail objects that concern Threads, which a request uses through `thread`. Each object identifies itself with a fixed `error_code` string.

Four of them carry that code and no other field:

- `ThreadAlreadyContinuedErrorDetails` uses `"thread_already_continued"`.
- `ThreadContinueInFlightErrorDetails` uses `"thread_continue_in_flight"`.
- `ThreadFingerprintMismatchErrorDetails` uses `"thread_fingerprint_mismatch"`.
- `ThreadNotFoundErrorDetails` uses `"thread_not_found"`.

The fifth, `ThreadUnsupportedRequestErrorDetails`, says more. Alongside `error_code: "thread_unsupported_request"` it may include `unsupported`, an array that is optional and can also be null. Every entry in the array names either a request field or an organization setting that Threads do not support.

Entries are of the type `ThreadUnsupportedFeatureName`, which has six values: `"cache_control"`, `"context_management"`, `"fallbacks"`, `"hipaa"`, `"inference_hooks"` and `"thinking"`. An object that reports two of them looks like this:

```json
{
  "error_code": "thread_unsupported_request",
  "unsupported": ["cache_control", "thinking"]
}
```

A client that reads this object has to cope with three forms of `unsupported`: absent, null, or an array of names. It also needs a branch for unfamiliar names. The Messages API reference instructs that, on a value you do not recognize, you send the full conversation without `thread`.